"Is the test running the real code, or a separate copy written just for scoring?" A backend developer asks this after working through a tutorial on enforcing content policies, because he has been burned before by benchmarks that measured something other than what the walkthrough taught.

In the content moderation cookbook of the anthropics/claude-cookbooks repository, titled "Content policy enforcement with Claude", the evaluation has no separate implementation of those parts. It uses `engine.py` and `pipeline.py` from the cookbook folder, `capabilities/content_moderation/`, and these are the same modules that the cookbook's guide imports. The evaluation runs the full pipeline on labeled samples and compares each decision to its expected label, so the decisions being scored come from the code he already met in the guide. To understand a result from `evaluation/run_eval.py`, he reads those two files.